Shopping by Supraise is a plugin listed in the Claude marketplace. It lets Claude shop on a user's behalf across major US retailers, and its listing names Amazon, Walmart, Target and Best Buy among them. The plugin brings these stores together in one place, so a person can compare prices and find gifts from a conversation with Claude. Payment is made on Supraise.